Is it worth sending `max_tokens: 1` requests during pauses so that the 5-minute prompt cache stays alive? On Claude Sonnet 5 and Claude Opus 5, Anthropic's August 2026 results say no. These keep-alive requests cost more on both models when every turn followed a pause of 6 minutes or longer. Their one advantage was 7.7% on Claude Sonnet 5 at 5% of turns paused, which shrank to rough parity at 10%, and Claude Opus 5 showed no measurable gap at 5% or 10%. Both models should use the 1-hour cache duration.